Priya runs a small online shop that sells handmade candles, and she already uses Claude to plan her week. She wonders whether she could also handle her paid search advertising from the same place, from setting up new campaigns to checking how they performed.

The Claude marketplace has a plugin for this, called Google Ads by Markifact. It is made by Markifact, and its purpose is creating, managing and reporting on Google Ads in Claude. Those three activities match what Priya wants: building ads, adjusting them afterward, and seeing the results.

To find it, she can look in either of the two marketplace categories where it is listed, Marketing and APIs. The plugin's page has an "Add to Claude" link for adding it.